A single request in Claude can both advance a candidate and label them, as in moving Anna to the next stage and tagging her as top-candidate. Other sample requests ask who applied this week, which jobs are actively hiring, what the pipeline for the Backend Engineer role looks like, and for a summary of candidates in the interview stage. These five examples appear on the Claude marketplace listing for the Teamtailor plugin.